**Q: My manager is nervous about letting a whole team hand Claude work in Slack because she thinks there's no way to cap the cost. Is she right?**

No, there is a control for that. Claude Tag, which lets team members tag Claude in their Slack workspace and delegate work to it, allows a spend limit to be set. The steps are on claude.com in the Claude Tag reference page titled "Set a spend limit." If your manager also wants a general overview before agreeing, support.claude.com has the article "What is Claude Tag?" and claude.com has "How Claude Tag works."